# Which setting changes when a Claude Desktop session compacts?

Claude Desktop sessions compact a long conversation by replacing it with a model-written summary. Behind an LLM gateway, the right adjustment depends on what you observe.

**Sessions should compact sooner.** Set the auto-compact window. A typical case is a provider that serves a natively 1M model with a window of only 200K tokens.

**Code sessions compact near 400K tokens on a 1M model.** That is the default. Anthropic tunes an auto-compact window per model, and it sits near 400K for a model ID containing the name of a current model with a native 1M context window, such as `bedrock/us.anthropic.claude-opus-5`. Some sessions, scheduled tasks among them, compact at a larger size. To use all 1M tokens, add a `modelSettings` entry per model version to Claude Code managed settings on each device. Follow the procedure for adding a key to Claude Code managed settings, because new managed settings can replace Claude Desktop's policy, sandbox included. Versions of Claude Desktop earlier than 18.19841.1 instead compact these Code sessions near the context window that the session assumes.

**Sessions compact near 200K tokens on an unrecognized ID.** This applies, for example, to a routing alias whose `inferenceModels` entry has no `behavesAs`, and it holds even when the provider accepts more. If the model behind the ID takes 1M-token requests, declare the 1M window:

- With `inferenceModels`, set a larger context window for that model.
- With models discovered from the gateway, mark the model as supporting 1M tokens in the gateway's model list and set `modelPrefer1mContext`.

Declaring the window is followed by having the gateway accept the `context-1m-2025-08-07` header value where `supports1m` or the mark is used, and by checking the gateway's logs.